Channel services in Zoom Contact Center, as named by the Contact Center Integration guide of the partner-built Zoom plugin for Claude, are chat, video, ZVA, and scheduled callback. The list appears in step two of the guide's core architecture, which reads "Start channel service (chat/video/ZVA/scheduled callback)." Step five later ends these services and cleans them up.